**Q: Does Dazzer have any rules on writing style?**

It does. The Dazzer plugin, listed in the Claude plugin marketplace, provides a memory for a person and their team's AI tools, and one of its seven skills, talking-with-the-person, describes how output is written for its reader. The reader is named first. The answer or the next action leads the text. The words are plain and sized to the need, and jargon and padding are left out. The skill's description also mentions giving one clear recommendation.